API tracing, Claude Platform's OpenTelemetry form that relies on a telemetry destination, includes support for `traceparent` propagation. It also comes with its own delivery rules, its own limits and its own delivery errors. All four subjects are covered at `https://platform.claude.com/docs/en/manage-claude/opentelemetry/api.md`, the same page that explains how a destination is added through the Admin API or the Console.